**What Predictive Site Ranking ranks sites on**

Predictive Site Ranking, part of Medidata's MCP Connector for Claude, ranks clinical trial sites. As described in the connector's Claude marketplace listing, the ranking is based on indication, past performance and various study criteria. Intelligent Trials customers use the tool during protocol planning, when they want to predict which of the sites align with enrollment goals.